`$client->beta->agents->create()` in the Claude PHP SDK creates a Claude Managed Agents agent, and for an MCP-enabled one it takes `name`, `model`, `mcpServers` and `tools`. The `tools` array may hold the agent toolset and an MCP toolset together. Agents are persistent, so this beta call belongs in setup, with the returned ID stored for later sessions. The code needs SDK 1.0.0+.

```php
$agent = $client->beta->agents->create(
    name: 'GitHub Assistant',
    model: 'claude-opus-5-6',
    mcpServers: [
        BetaManagedAgentsURLMCPServerParams::with(name: 'github', url: 'https://api.githubcopilot.com/mcp/'),
    ],
    tools: [
        BetaManagedAgentsAgentToolset20260401Params::with(
            defaultConfig: BetaManagedAgentsAgentToolsetDefaultConfigParams::with(
                permissionPolicy: BetaManagedAgentsAutoPolicy::with(),
            ),
            configs: [
                BetaManagedAgentsWebFetchToolConfigParams::with(enabled: false),
                BetaManagedAgentsWebSearchToolConfigParams::with(enabled: false),
            ],
        ),
        BetaManagedAgentsMCPToolsetParams::with(mcpServerName: 'github'),
    ],
);
```